According to its Claude marketplace listing, the Cortellis CMC Intelligence MCP accepts questions written in natural language and returns accurate, referenced answers supported by authoritative regulatory sources. This Model Context Protocol connector draws on Clarivate's regulatory content about chemistry, manufacturing and controls (CMC). The listing adds that users can reach the content they have subscribed to and licensed, and work through complex guidance, directly within Claude.